**Q: My old script used `claude --bg --print` and never complained. After updating Claude Code it reports a conflict. Is this a regression?**

The script was already broken, and the update made that visible. Before v2.1.198, combining `--bg` with `-p` or `--print` silently created a background job that could never be attached to. Claude Code v2.1.198 and later print this message instead:

```text
--bg and --print conflict: --print never starts the interactive session that `claude agents` attaches to, so the job would be unattachable. The prompt is the positional — drop --print: `claude --bg '<task>'`.
```

`--bg` starts a background session for `claude agents` to attach to, while `--print` runs non-interactively. Remove one of the two flags from the script.